**Declaring that a Kotlin MCP server offers tools**

A Kotlin Model Context Protocol (MCP) server that provides tools (functions callable by an LLM with user approval) states its identity and its tools capability when it is constructed. In the weather tutorial, tool registration follows immediately, and the transport is created only afterward. The identity is `Implementation(name = "weather", version = "1.0.0")`, and the capability is `ServerCapabilities.Tools(listChanged = true)`. Both reach the MCP Kotlin SDK's `Server` constructor:

```kotlin
val server = Server(
    Implementation(name = "weather", version = "1.0.0"),
    ServerOptions(capabilities = ServerCapabilities(tools = ServerCapabilities.Tools(listChanged = true))),
)
```